**Q: New to this, so sorry if it's obvious. When I open my Claude Code session on my phone with Remote Control, do I have to stop typing in the terminal?**

You don't have to pick one device. Remote Control, the Claude Code feature that links claude.ai/code and the Claude mobile app to a session on your machine, keeps every connected device in sync. That covers the conversation itself, along with the progress of any subagents and dynamic workflows in the session. You could send one message from the terminal, the next from a browser and a third from your phone, and all three would belong to the same conversation.